Owen, a graduate student watching his token use, has two jobs for Claude Code. The first is finding every call to a deprecated function across his simulation code. The second is a thorough argument over how to redesign the simulation's core, with opposing views pressed hard.

The search belongs to subagents, Claude Code's quick, focused workers for tasks where only the result matters. They cost fewer tokens because their results are summarized back to the main context.

The redesign suits an agent team, where a lead session coordinates independent teammates. Teams are meant for complex work in which teammates must share findings, challenge each other and coordinate on their own. The token cost is higher, since each teammate is a separate Claude instance. Agent teams are experimental and disabled by default, so Owen must set `CLAUDE_CODE_EXPERIMENTAL_AGENT_TEAMS` to `1` before trying one.